**Dynamic workflows on a self-hosted Claude Managed Agents server**

Dynamic workflows belong to multiagent orchestration, the Claude Managed Agents capability for handing work to other agents. On a self-hosted server, they are subject to that server's settings, which can limit them or turn them off. Anthropic's hosted Multiagent orchestration guide has the examples for the feature, and the self-hosted server's configuration is the additional thing to check when you use those examples.